**Where a session name like `mac-quiet-otter` comes from**

A Claude Code user may find a session listed as something like `mac-quiet-otter` without having chosen that name. It is the name that the Claude app and claude.ai display for the same session. Claude Code uses it in listings for a session that is still untitled, starting with v2.1.349, and it does so when Remote Control is on.